An advisor who has just received a written estate brief still has some things to decide and some gaps to fill. Three prompts cover this: where to dig further (two to four plainly named options), whether to convert the file to .docx or .pdf, and what the advisor can supply for any source that did not answer, such as a manual summary of the last meeting. Including every one of these in the closing chat message is a requirement that the estate-and-tax-brief skill in Anthropic's Claude for Financial Advisors plugin sets for Claude.